**Managing storage locations for Zoom Video SDK**

Adding a storage location in the Zoom Video SDK API takes `POST /videosdk/settings/storage/location`, and GET on the same path lists locations. Once a location has an ID, GET, PATCH and DELETE on `/videosdk/settings/storage/location/{storageLocationId}` read, change and delete it. The overall settings are updated separately through `PATCH /videosdk/settings/storage` (operation ID `byosStorageSwitchPatch`). The Zoom plugin's reference groups these calls under Byos Storage, short for Bring Your Own Storage.